A finance systems developer wants Claude chat project activity split by team and by person, but the rows that her script receives contain no team or member fields at all.

Get Chat Project Usage, the Claude API's beta endpoint at `GET /v1/organizations/analytics/apps/chat/projects` (Claude Enterprise plan, `read:analytics` scope), adds those fields only on request. `rbac_group_id`, the tagged ID (`rbac_group_...`) of a role-based access control group, appears only when the request sends `group_by[]=rbac_group_id`. Likewise, `user_id` appears only with `group_by[]=user_id`.

`rbac_group_name`, the group's display name, accompanies `rbac_group_id` when name resolution is available. It is null if the group was deleted or its name could not be resolved, so she should key her table on `rbac_group_id`. A user counts toward every group held at any point during each covered UTC day, so group rows can sum above organization-level totals.